`/v1/environments/{id}` addresses a single environment, a reusable container configuration template, in the Claude Managed Agents (beta) API. Three methods work on it. `GET` retrieves the environment. `POST` updates it, with changes reaching only new containers while existing sessions keep their original config. `DELETE` deletes it and returns 204.

```
GET    /v1/environments/{id}
POST   /v1/environments/{id}
DELETE /v1/environments/{id}
```